**Careful steps, bounded journey**

The developer of a chemistry-tutoring agent on Claude Opus 5.6 wants each problem worked with care, but wants a practice session's overall work kept in bounds. Turning down the reasoning level was the first attempt, and it targeted the wrong thing.

The Claude Messages API has one control for each concern, and they are complementary. The `effort` parameter tunes depth: how deeply Claude reasons about each step. A task budget tunes breadth: how much total work Claude does across the agentic loop. Both live in `output_config`, so depth can stay high while the total is limited. In Python:

```python
output_config = {
    "effort": "high",
    "task_budget": {"type": "tokens", "total": 64000},
}
```

Task budgets are in beta, require the `task-budgets-2026-03-13` header and a supported model, and are advisory, not enforced.